**Q: Everyone here already logs in with Okta. For Claude Desktop on 3P on Amazon Bedrock through IAM Identity Center, can they keep using those logins, and would I have to redo the device setup?**

A: They can keep them. As an optional part of the AWS setup, you can configure Okta, Microsoft Entra ID, or another SAML identity provider as the identity source for IAM Identity Center. Users then sign in with their existing corporate credentials.

The per-device steps for Claude Desktop on 3P stay the same. AWS covers the federation procedure in "Connect to an external identity provider" in its documentation. IAM Identity Center is what issues per-user AWS credentials for the named-profile and in-app AWS sign-in approaches.